**On a Claude export event, how do I tell where the file went and which chat it came from?**

Read `export_destination` on the `claude_file_exported` activity in the Compliance API feed (`GET /v1/compliance/activities`). It takes one of four values: "connector", "device", "google_drive" or "unspecified". For the origin, check `claude_chat_id`, which names the conversation (for example "claude_chat_01HX...") if the export started in a chat.

Don't assume every event identifies the file by ID. `claude_file_id` is given only when the file has a stored file record. Files that exist only inside a session have no file ID, so your parser has to accept a null or missing value in that field.